Rosa builds internal software for a veterinary clinic chain. Every discharge summary her app generates needs the same long set of instructions, a small dosage-formatting script and a reference sheet, and she keeps pasting all of it into each call to the Claude API.

Skills on the Claude Platform fit this job. A Skill is a folder of instructions, scripts and resources that Claude loads dynamically to do better on a specialized task. The heart of every Skill is a file named `SKILL.md`, which holds the packaged instructions. Rosa puts her discharge instructions in `SKILL.md`, places the script and reference sheet in the same folder, and uploads the folder once. From then on she can attach that Skill to any `messages.create` call. On the Claude API, those calls must also have the code execution tool turned on, because Skills run inside its container.